**The `weather` skill and status on demand (On-Call Kit)**

The `weather` skill, routine 6 in `templates/routines.md` of Anthropic's On-Call Kit, is an opt-in, event-gated standing report. (A skill is a markdown instruction file for one job.) It uses four mood tiers: sunny, partly_cloudy, overcast and stormy. Their boundaries are set in the setup Interview, and the skill reads them and never invents them (CLAUDE.md rule 15). The default in ONCALL.md is no standing status service: status requests are answered from the open incident records plus health signals the team chooses.